**One check before a ski resort's upgrade ticket is closed**

A ski resort's booking assistant calls Claude through Claude in Microsoft Foundry. The developer's ticket for moving to Claude Opus 5.6 (`claude-opus-5-6`) has a single step: change the model ID.

It needs another step first. Claude Opus 5.6 requires 30-day data retention unless the organization is eligible to use it with zero data retention (ZDR). When the model launched on December 21, 2026, Anthropic advised two groups to check that they meet this requirement: organizations that use ZDR, and organizations that reach Claude through a cloud platform.

The resort belongs to the second group, so the advice applies whether or not it uses ZDR. The developer confirms that the organization either has 30-day retention or is eligible to use Claude Opus 5.6 with ZDR, and then makes the switch.